**`anthropic_beta_rbac_group_member` (Terraform resource)**

`anthropic_beta_rbac_group_member` is a resource in the Anthropic Terraform provider, and it represents one User's membership in an RBAC (role-based access control) Group. The provider manages an Anthropic organization and Claude Managed Agents resources as code. Its only official source address is `anthropics/anthropic`. The provider is in public beta, so continued development may bring breaking changes that require updates to a configuration using this resource.